**Contact Center Web 5-Minute Preflight Runbook**

The Contact Center Web 5-Minute Preflight Runbook is a checklist for developers working on a Zoom Contact Center web integration. Its opening instruction is "Use this before deep debugging." The file is `RUNBOOK.md` under `skills/contact-center/web/` in the Zoom plugin, a partner-built Claude plugin for planning, building and debugging Zoom integrations. The plugin lives at `partner-built/zoom-plugin` in Anthropic's GitHub repository `anthropics/knowledge-work-plugins`.